`virtual-agent/web`, the Zoom plugin's skill for Zoom Virtual Agent web embeds, chains to four other skills in the same partner-built plugin in Anthropic's knowledge-work-plugins repository. The parent virtual-agent skill handles product-level architecture and drift checks, contact-center/web supplies Contact Center web context, and oauth and rest-api cover backend workflows. Its Chaining list gives the relative paths:

```markdown
- Product-level architecture and drift checks: [../SKILL.md]
- Contact Center web context: [../../contact-center/web/SKILL.md]
- OAuth or REST for backend workflows: [../../oauth/SKILL.md], [../../rest-api/SKILL.md]
```